Lucía maintains a status dashboard for a travel booking company. She wants a panel that shows how the Claude API's recent sends to the company's trace collector went, and she wonders how fresh those readings will be.

The Claude API records this as delivery health for each telemetry destination, an OpenTelemetry destination registered for the organization. Two objects describe it. `TelemetryDestinationDeliveryHealth` holds the most recent delivery results that the API records for the destination. `TelemetryDestinationSignalDeliveryHealth` holds the most recent delivery results for one signal of the destination. Lucía can read recent delivery results by retrieving the destination:

```
GET /v1/organizations/telemetry_destinations/{destination_id}
```

In both objects, the values can lag behind the latest deliveries. Her panel should present them as the most recently recorded results, since a delivery that just happened may not be reflected yet.